**Deductions of 5,000, 6,800 and 7,200**

Thinking and a first `bash` call take 5,000 tokens in a sample security audit, leaving roughly 95,000. Next, a 2,800-token tool result and 4,000 tokens of thinking plus another tool call take 6,800, leaving roughly 88,200. Last, a 1,200-token tool result and a 6,000-token findings report take 7,200, leaving roughly 81,000. The starting figure came from `task_budget: {type: "tokens", total: 100000}`, Claude's advisory task budget, which is in beta on the Claude API and requires the `task-budgets-2026-03-13` header.